Claude Opus 5.5 is the lowest priced of the older Opus models on Claude Platform, at a base rate of $4 input and $20 output per MTok (million tokens). Claude Opus 5, Claude Opus 4.8, Claude Opus 4.7 and Claude Opus 4.6 each cost $5 input and $25 output. Those five models share a 1M-token context window and a 128K-token max output. Claude Opus 4.5 is also priced at $5 and $25, yet its context window is 200K tokens and its max output is 64K tokens.